**I'm new to this and saw the phrase "share one brain across agents" on the Notion connector for Claude. What is that supposed to mean?**

"Share one brain across agents" is the name that the Notion connector's Claude marketplace listing gives to one of its key features. According to the listing, you store memories and skills in Notion so that your agents follow your preferences and ways of working. Notion serves as the shared place that holds them, which fits the listing's broader claim that an agent works from the same context as the team and other agents. The connector's tool list includes `notion-memory-search`, along with skill tools such as `notion-upload-skill` and `notion-download-skill`.